**`%25` and `%2` as markers of a readable credential**

`%25` anywhere in a value, or `%2` at its end, marks an `environment_variable` credential that sandbox code could read in a self-hosted Claude Managed Agents deployment with the egress gateway. Look through your credentials for either pattern. Hold off on replacing the ones you find until every egress gateway has been upgraded, so that the new values aren't exposed in turn.